Haiku 5.5 can get input from Opus 5.5 at a judgment call, mid-turn and inside one request, and still write the plan on its own. That is the arrangement in `04_advisor.py`, part of the Building blocks code-along in Anthropic's `anthropics/cwc-workshops` repository.

```bash
python 04_advisor.py
```

The model on the request, called the executor, may be swapped for `claude-sonnet-5-5`, subject to the rule that it sits at or below the advising model. The consultation runs through a server tool named `advisor`, the advisor tool, which is in beta (`advisor-tool-2026-03-01`).